Kofi's personal MCP servers disappeared from Claude Code, and he wants the version of his config file from before the change. He never made a copy himself.

Claude Code may have one. The file `~/.claude.json` stores app state, account details, UI toggles and personal MCP servers. When Claude Code rewrites it, the earlier version is copied into `~/.claude/backups/`. The five newest copies are retained, together with a copy of any version that couldn't be parsed.

Kofi shouldn't treat the folder as a long-term archive. Once copies pass the `cleanupPeriodDays` cutoff, 30 days by default, they are deleted, including the last one that still holds his configuration. A new copy of the current file is left behind only when three conditions are met: the file parses, it holds his configuration, and it is under 8 MiB.